**Q: Scopes for Zoom Team Chat Groups?**

Zoom's classic OAuth scopes have three, all prefixed `imgroup`. Their APIs refer to these groups as IM directory groups. The Zoom plugin's classic scopes reference (anthropics/knowledge-work-plugins repository) breaks them down this way:

- `imgroup:read:admin` has three APIs: list IM directory groups, retrieve one group and list its members.
- `imgroup:write:admin` has those three plus five more: create, update and delete a group, add members and delete a member.
- `imgroup:master` lists the same eight APIs as the write scope and applies to a sub account's groups.

Their descriptions, in that order, are "View Zoom Team Chat Group information", "View and manage Zoom Team Chat Groups" and "View and manage sub account's Zoom Team Chat Groups".